A developer can add entries to the list-valued parts of Claude Code's Bash sandbox configuration, since arrays are merged across whichever settings scopes the session loads. Organizations that want to restrict such changes have managed-only locks available. Two keys follow another rule: once managed settings, the ones an organization deploys, define whether the sandbox is on or whether Claude Code exits when it can't start, the managed value applies. Those keys are `sandbox.enabled` and `sandbox.failIfUnavailable`.